**Distill once, ask many times**

Imagine a collection of product manuals that receives questions day after day. One way to cut the expense is to condense the whole corpus a single time into a wiki and then draw later answers from that wiki, at a fraction of the cost. Claude Managed Agents (beta) has a sample of this approach, the knowledge wiki quickstart, which is published under `managed-agents/knowledge-wiki` in `anthropics/claude-quickstarts` on GitHub.